A sales director tells HR that a rep has been missing the mark for a year and should go, yet the rep received a bonus last quarter. Step 5 of the termination-review skill, in the employment-legal plugin of Anthropic's claude-for-legal repository, is a documentation check aimed especially at performance terminations. Claude asks whether a paper trail exists: written warnings, a PIP (performance improvement plan), feedback documents. It asks whether that trail tells a consistent story, and whether anything in writing contradicts the stated reason, such as a recent positive review, bonus or promotion. The rep's bonus is one of those contradictions. The skill also poses the "why now" question: if this person has been underperforming for a year, what changed? The answer should be documented, and the default memo flags any gaps.